Anthropic's Python SDK 1.0 is a breaking release, meaning that code written against earlier versions may need changes. Anthropic advises checking before upgrading. The release raises the required Python version to 3.10 or later, moves the HTTP layer from httpx to httpx2, removes long-deprecated parts of the SDK and changes some client behavior. A migration guide accompanies Python SDK 1.0 and gives before-and-after snippets for every change.